Helm and Docker Compose are the two ways to deploy the Claude Enterprise MCP tunnel stack, the containers that connect private Model Context Protocol (MCP) servers to claude.ai. Helm deploys the stack on Kubernetes. Docker Compose deploys it on a Linux host. Each has its own setup guide, and both guides end with a running tunnel and a tested connector.